**`amount` of 0 with `list_amount` above 0**

`amount` equal to 0 alongside a `list_amount` greater than 0, on a row from the Usage and Cost Analytics API cost endpoint, usually means that the Linked billing customer paid for everything in that row. Treat it as the usual reading and not as a guarantee. The two fields are how you identify the payer, since the API has no field that names who paid and no filter that selects by payer. Linked billing is part of Claude Platform OAuth, a Beta Service whose endpoints, parameters, and behavior can change.